Once you know how your SDK reads a self-hosted queue, you can derive how it stops a session, because both methods sit in the same place in Claude Managed Agents (beta). Go and C# append `Stats()` or `Stop()` to `client.Beta.Environments.Work.`. PHP appends `stats()` or `stop()` to `$client->beta->environments->work->`, Java and Rust to `client.beta().environments().work().`, and Python, TypeScript and Ruby to `client.beta.environments.work.`. From a shell, the pair is `ant beta:environments:work stats` and `ant beta:environments:work stop`.